`SubQuestionQueryEngine`, the LlamaIndex engine that decomposes a complex query into sub-questions, calls the Claude Messages API several times per query. In the Claude Cookbook notebook "SubQuestionQueryEngine" (March 1, 2024), which is written in Python and sets `claude-opus-5-5` as the LLM, the log records a separate request for each sub-question's answer:

```
HTTP Request: POST https://api.anthropic.com/v1/messages "HTTP/1.1 200 OK"
```

A single `aquery` call comparing Uber's and Lyft's 2021 10-K filings therefore does not map to a single API request.